**Does filling in `store.database_url` switch self-hosted Claude Managed Agents over to PostgreSQL automatically?**

No. The backend is chosen by a separate setting, `store.backend` (`CMA_STORE__BACKEND`), which has two values. `memory` is the default, and a restart erases everything kept there. `postgres` keeps the data in PostgreSQL.

```yaml
store:
  backend: postgres
```

The other database settings under `store`, including `store.database_url` and `store.pool_max_conns`, apply only with `store.backend: postgres`. A setting that works with just one store stops the server from starting if you set it while using a different one, so choose `postgres` whenever you configure those keys.